The patients in a neurologist's planned trial will stop their usual pills before starting, and some will then receive a dummy tablet at one of several hospitals. He asks whether generic safety wording is enough.

According to the NIH/FDA protocol template in the clinical-trial-protocol skill (Anthropic's anthropics/healthcare GitHub repository), the adverse events section, 8.3, should be tailored to specific study characteristics. Its list includes an investigational new drug or investigational device, washout from a current medication regimen, placebo use in a population with a diagnosed disease, the need to select an appropriate toxicity grading scale, and conduct at multiple sites requiring centralized safety oversight. Washout, placebo and multiple sites all apply to his design, so his Section 8.3 should address each. The list is "including but not limited to" these items, so other features of his trial may also call for tailoring.